**Pairing `admin_request_created` with the Connectors API**

`admin_request_created` tells an Activity Feed reader which Claude Enterprise member asked for a connector, because the member is the actor. The connector itself goes unnamed. Two reads in the Admin API's Connectors API supply the missing side: `GET /v1/organizations/connector_requests` has an entry per connector that current members asked for, and `GET /v1/organizations/connector_requests/{directory_connector_id}/requesters` has an entry per time a current member asked. Both are in beta, need `anthropic-beta: ce-connectors-2026-09-16`, and aren't available when HIPAA readiness is enabled.